The test suite of a property-management helpdesk bot includes a check that options given to its `reply()` wrapper reach Claude. The only option it checks is the randomness value. During the upgrade to the `anthropic` Python SDK 1.x, that argument is removed from the wrapper, because `messages.create()` now raises a `TypeError` for `temperature`, `top_p` and `top_k`. The test seems ready for deletion.

It still has a purpose, which is proving that options pass through. The developer can point it at parameters that remain in 1.x, such as `stop_sequences`, `metadata`, `service_tier` and `max_tokens`:

```python
from unittest.mock import MagicMock

def reply(client, **options):
    return client.messages.create(
        model="claude-opus-5-6",
        messages=[{"role": "user", "content": "My sink is leaking."}],
        **options,
    )

def test_options_pass_through():
    client = MagicMock()
    reply(client, max_tokens=256, stop_sequences=["END"])
    sent = client.messages.create.call_args.kwargs
    assert sent["max_tokens"] == 256
    assert sent["stop_sequences"] == ["END"]
```